The Token and Scope Troubleshooting guide in the Zoom plugin, a partner-built Claude plugin in Anthropic's knowledge-work-plugins repository, opens with four symptoms that mark a token or scope problem in a Zoom integration. Three are error messages:

- `Invalid access token`
- `Access token is expired`
- `does not contain scopes:[...]`

The fourth is a behavior report rather than an error string: the integration "works for me but not for other users/accounts".